On a `Variant`, one of the versions compared in a hillclimb/v2 `state.json`, the optional `model` field lists the distinct `row.model` values found in that variant's rows. It may be a single string or an array of strings. When more than one value is present, the renderer of `report.html` displays a "mixed" chip.

```ts
model?: string | string[]
```